Sofia, a freelance front-end developer, installed a Claude Code plugin that came with a connection to a design service she isn't using this month. She opens `/mcp`, the list of MCP (Model Context Protocol) servers, looking for a way to delete that entry, and wonders whether she has to give up the whole plugin.

Servers that a plugin provides appear in `/mcp` with indicators showing that they come from plugins. They are added by installing the plugin and removed by uninstalling it, not with `/mcp` commands. Sofia has a lighter option: she can toggle the installed plugin server off in `/mcp`. Claude Code then stops connecting to that server, and the plugin stays installed. If she later wants the server gone altogether, uninstalling the plugin is the way to remove it.